ANJU Singapore Property Search, a plugin in the Claude marketplace for finding Singapore homes on anjuspace.com, is made by Shark Bunny Studio Pte. Ltd. Its listing places it in two categories, Travel and Websites. The developer tier shown for the plugin is Verified, a label for plugins that come from developers whose identity Anthropic has verified.